**Quick check: are cached tokens already folded into a session's input count, or do they sit somewhere else?**

They sit in their own fields. On a Claude Managed Agents (beta) session, `usage.input_tokens` counts uncached input only, summed over every model call in the session. Tokens read from the prompt cache go to `cache_read_input_tokens`, and tokens spent creating cache entries go to the `cache_creation` object.

```json
"usage": {
  "input_tokens": 5000,
  "output_tokens": 3200,
  "cache_read_input_tokens": 20000,
  "cache_creation": {
    "ephemeral_5m_input_tokens": 2000,
    "ephemeral_1h_input_tokens": 0
  }
}
```

Here 5,000 tokens were uncached, 20,000 were served from the cache, and 2,000 were cache-creation tokens. The output side is a single number: `output_tokens` is the total output across all of the session's model calls.